**How to configure Claude Opus 5 across platforms**

An application that reaches Claude Opus 5 through several platforms needs the right model ID for each one, along with the model's limits.

**Step 1: Map each platform to its ID.** Five of the seven platforms share one ID, and only the two Amazon Bedrock variants add a prefix. This Python dictionary holds the mapping, and its keys are labels chosen for the application.

```python
OPUS_5_IDS = {
    "claude_api": "claude-opus-5",
    "microsoft_foundry": "claude-opus-5",
    "claude_platform_on_aws": "claude-opus-5",
    "google_cloud_google_managed": "claude-opus-5",
    "google_cloud_anthropic_managed": "claude-opus-5",
    "amazon_bedrock": "anthropic.claude-opus-5",
    "amazon_bedrock_runtime": "global.anthropic.claude-opus-5",
}
```

The two Google Cloud entries stand for Claude Models on Google Cloud (Google managed) and Claude Models on Google Cloud (Anthropic managed). The last entry is Amazon Bedrock (bedrock-runtime).

**Step 2: Record what the model accepts and returns.** Claude Opus 5 takes text and images as input and produces text. Its context window is 1M tokens, and its maximum output on the synchronous Messages API is 128K tokens.

**Step 3: Look up limits in code.** The Models API lets a program query the limits and capabilities of Claude Opus 5, which is an alternative to copying the figures into configuration by hand.

**Step 4: Note the lifecycle next to the mapping.** Claude Opus 5 is a legacy model with a retirement date no sooner than July 24, 2027. Keeping the IDs in one dictionary gives the team a single place to edit when it moves to Claude Opus 5.6, the current Opus model.